**Knowing when skill usage results are finished**

*Is `next_page` a page number I can increment? And how do I tell that I've reached the end?*

It isn't a number. Get Skill Usage (`GET /v1/organizations/analytics/skills`) uses cursor-based pagination, and the top-level `next_page` field, which sits beside the `data` array, is an opaque cursor string for the next page of results. Opaque means that the value isn't meant to be parsed or calculated from. When there are no more results, `next_page` is null, and that is the signal to stop your loop. Grouped responses paginate through `next_page` in the same way as ungrouped ones. The endpoint is available on a Claude Enterprise plan and requires an API key with the `read:analytics` scope.